**What automatic caching targets in a Claude request**

Automatic caching, the recommended form of prompt caching in the Claude API, targets the last cacheable block in the request. No content block is annotated. The whole setup is one top-level argument, `cache_control={"type": "ephemeral"}`, and the API works out which block that is. This Python SDK call has no marker inside `system` or `messages`:

```python
import anthropic

client = anthropic.Anthropic()

response = client.messages.create(
    model="claude-opus-5-6",
    max_tokens=16000,
    cache_control={"type": "ephemeral"},  # auto-caches the last cacheable block
    system="You are a reviewer of this long contract...",
    messages=[{"role": "user", "content": "List the deadlines"}]
)
```